A perpetual term when the team's playbook allows only a finite period, a one-way agreement when the playbook insists on mutual, or a governing law on the playbook's "never" list: each of these halts a non-disclosure agreement until legal has been consulted. More generally, the trigger is a "never accept" position or a structure at odds with the team's standard posture. Such NDAs are classified RED by Claude under nda-review, the NDA triage skill of the commercial-legal plugin in Anthropic's claude-for-legal GitHub repository.